The alts-brief skill is part of Claude for Financial Advisors, Anthropic's plugin published in the GitHub repository anthropics/claude-for-financial-advisors. It prepares a meeting-ready brief on alternative investments ("alts") for a client, household, IRA, trust or named account ahead of a review. The brief covers what is on platform, how those holdings track against the client's goals and what needs attention. It places all of this beside the liquid book, so the advisor sees the whole household rather than the alts sleeve in isolation.